**My refresh call to the Claude OAuth token endpoint fails with `invalid_scope`, even though I pass `scope=billing:attribution`, the same scope the customer approved. Why?**

Sending `scope` at all is the problem. In Claude Platform OAuth (beta), a refresh for a billing connection, one approved with `billing:attribution`, must omit the `scope` parameter. Send `grant_type` set to `refresh_token`, the `refresh_token`, and your client authentication parameters.

The pushed authorization request and token endpoints return `invalid_scope` in three situations:

1. The scope isn't allowed for your app.
2. A billing connection's refresh included `scope`.
3. `billing:attribution` has been removed from your app.

The third case has an extra cost: a code exchange that fails this way also consumes the authorization code, so that code can't be exchanged afterward.